Claude Models on Google Cloud comes in two offerings, and their support for web domain restrictions is not the same. The Anthropic managed offering lists the Messages API as Available and Managed Agents as Beta (header `managed-agents-2026-04-01`). The Google managed offering lists only the Messages API, as Available. All models are covered in each listing. The feature limits the sites that `web_search` and `web_fetch` reach through `allowed_domains` or `blocked_domains`.